**Checking group membership against another system**

Reconciliation against an external system of record needs Claude's own view of which groups exist and who is in them. A reporting dashboard or a starting user list for eDiscovery needs similar data: linked organizations, their users, and their defined roles. For a Claude Enterprise organization, all of this comes from the directory endpoints of the Compliance API, which cover both role-based access control (RBAC) groups and groups provisioned by SCIM, the System for Cross-domain Identity Management.